The List Workspaces endpoint on Claude Platform returns an organization's workspace IDs, which the Rate Limits API needs in the path `/v1/organizations/workspaces/{workspace_id}/rate_limits`. Its results include the default workspace only when the request passes `include_default=true`. The IDs can also be found without code, under Workspaces in the Claude Console at `platform.claude.com/settings/workspaces`.